An engineering lead tracks Claude's parallel tasks in a spreadsheet with a hand-updated status column, and it is out of date by lunch.

Projects in Claude Code (public beta on Pro, Max, Ultra, Team, and Enterprise plans) already keeps that list. Claude runs each task in a project as a thread, and the **Threads** tab of the Overview pane beside the conversation groups threads by state:

- **Ready for review**: the pull request is open and awaiting review.
- **Waiting on you**: the thread needs a reply or approval, or it failed.
- **Working**: still running.
- **Landing**: the pull request is queued to merge, or approved with auto-merge on.
- **Idle**: finished and not waiting on anything.
- **Resolved**: marked done.

There is no separate group for failures, so the lead looks under **Waiting on you** for both failed threads and open questions.